The 1024-character limit is a hard cap that the Agent Skills specification places on the `description` field in a skill's `SKILL.md` frontmatter. When an optimized description is applied to a skill, one of the verification steps is to confirm that the new text is under this limit. The check follows the edit to the field and precedes testing whether the skill triggers. It matters at this stage because descriptions tend to grow while they are being optimized.